**Worked example: one round of a tool loop in MCP Sampling**

Sampling in the Model Context Protocol (MCP) lets a server request an LLM completion through the client. It is deprecated as of protocol version `2026-07-28`, so this example serves existing implementations; new ones SHOULD NOT adopt the feature. A server may send tool-enabled sampling requests only to clients that declared the `sampling.tools` capability.

The server offered a `get_weather` tool. The result came back with `stopReason: "toolUse"`, meaning the model wants to use one or more tools, and with this content block:

```json
{
  "type": "tool_use",
  "id": "call_abc123",
  "name": "get_weather",
  "input": { "city": "Paris" }
}
```

After getting the tool's output, the server adds this user message:

```json
{
  "role": "user",
  "content": [
    {
      "type": "tool_result",
      "toolUseId": "call_abc123",
      "content": [
        { "type": "text", "text": "Weather in Paris: 18°C, partly cloudy" }
      ]
    }
  ]
}
```

Two MUST-level rules shape that message. The `toolUseId` repeats the `id` of the tool use, because each `ToolUseContent` item needs a `ToolResultContent` item that matches it; three tool uses would need three results. The message also carries nothing besides tool results, as text, image or audio blocks are not allowed next to them in this reply.

The model may request tools again, which starts another round. Both the client and the server SHOULD cap the number of iterations in such a loop.

One general requirement holds throughout the exchange: client and server alike MUST handle sensitive data appropriately. It binds more strongly than the iteration limit, and more strongly than the SHOULD-level recommendations on approval controls, content validation, model hints and rate limiting.